**Q: ip-legal onboarding, the question about what kind of IP I do. One choice only?**

No, it is select-all-that-apply. The cold-start-interview skill in the ip-legal plugin (from Anthropic's claude-for-legal GitHub repository) offers six IP subject matters in its practice-mix question:

- Patents: prosecution, litigation, licensing
- Trademarks: clearance, prosecution, enforcement, brand protection
- Copyright: clearance, licensing, DMCA, enforcement
- Trade secrets: protection programs, misappropriation, employee exit
- Open source: compliance, licensing, policy
- Design: design patents, trade dress

You pick every area that fits, and the skill uses those picks to decide which later interview questions apply to you.